For an investment memo to reflect current figures without an analyst collecting them by hand from several places, Claude needs direct access to the firm's financial data providers. That access comes from connectors, and setting them up is a required step before requesting the memo. To find them, open Claude's settings and look through the connector library, which lists tools from financial partners. Claude Enterprise customers have the capabilities this workflow depends on, though each provider may also expect the firm to hold a subscription or license already.